**Raising Sonnet's quality on complex tasks: cost or maximum lift**

Two goals point to two different partners for a Claude Sonnet executor (such as `claude-sonnet-5`) working on complex tasks. If total cost should stay similar or drop, let Sonnet consult an Opus model. If the largest possible quality gain matters most, let it consult Claude Fable 5.2. In both cases the higher-tier model supplies plans and course corrections mid-generation while Sonnet does the work. The Claude API feature that makes this pairing possible is the beta advisor tool, and its results vary by task.